Before marking an in-scope Standards Track proposal `Final`, a Model Context Protocol (MCP) sponsor checks more than the reference implementation. The sponsor must see either a merged conformance scenario carrying the SEP number as its tag, together with a complete traceability file mapping requirements to checks or exclusions, or an exemption written into the SEP itself. Tracking the reference implementation comes from SEP-1850; the conformance confirmation was added on top by SEP-2484, created 2026-03-27.